**`claude_tag.bundles` (Anthropic Python SDK, beta)**

`client.beta.organization.claude_tag.bundles` manages Claude Tag bundles. `create(**params)` sends POST /v1/organizations/claude_tag/bundles, `retrieve(bundle_id)` sends GET /v1/organizations/claude_tag/bundles/{bundle_id}, and `update(bundle_id, **params)` sends POST to that {bundle_id} path. All three return `BetaClaudeTagBundle`. `list(**params)` sends GET /v1/organizations/claude_tag/bundles and returns `SyncPageCursor[BetaClaudeTagBundle]`. The SDK reference lists no delete method for bundles.

```python
client.beta.organization.claude_tag.bundles.create(**params)
client.beta.organization.claude_tag.bundles.retrieve(bundle_id)
client.beta.organization.claude_tag.bundles.update(bundle_id, **params)
client.beta.organization.claude_tag.bundles.list(**params)
```